The smallest valid body for inviting someone to an organization through the Claude API contains an address and a role. Those values go in `email`, which must be a string formatted as an email address, and `role`. Everything else can be left out: the `rbac_group_ids` array in the body and the `anthropic-version` request header are both optional. These rules belong to Create Invite, the beta organization endpoint at `POST /v1/organizations/invites`.